**Saw `incomplete_mcp_tool_use` in a log. What's the naming scheme?**

*Just joined a project that uses Resumable Messages on the Claude API, and this type name is new to me. Are there others like it?*

There are six at present. When a response pauses inside a block, `incomplete_content` shows that unfinished block as an item whose type is `incomplete_` joined to the block's own type. Your log entry was an `mcp_tool_use` block that didn't finish. The full set:

* `incomplete_text`
* `incomplete_thinking`
* `incomplete_connector_text`
* `incomplete_tool_use`
* `incomplete_server_tool_use`
* `incomplete_mcp_tool_use`

The list is open, because new types can be added to this beta feature, so let your code tolerate unfamiliar names. One block breaks the pattern: `redacted_thinking` has no `incomplete_` counterpart, and a response that stops inside such a block leaves `incomplete_content` empty.